`base64.standard_b64encode`, from Python's `base64` module, produces the encoded data for a Claude image block, the part of a user message that carries a picture. The Claude Academy course on Claude with Google Cloud's Vertex AI opens the file in `"rb"` mode, encodes its contents, and decodes the result to a UTF-8 string. The resulting `image_bytes` value goes in the block's `data` field.

```python
import base64

with open("image.png", "rb") as f:
    image_bytes = base64.standard_b64encode(
        f.read()
    ).decode("utf-8")
```